**Q: I can't find a "Datadog (US1)" choice in Claude Tag's connector list. Which entries cover the US sites?**

US1 is the entry named simply **Datadog**. It's Datadog's default site, and its API host is `api.datadoghq.com`. The other US sites have labeled entries: **Datadog (US3)** uses `api.us3.datadoghq.com`, **Datadog (US5)** uses `api.us5.datadoghq.com`, and **Datadog (US1-FED)** uses `api.ddog-gov.com`. Don't confuse US1-FED with US1, because they have different hosts. Choose the entry for the site your Datadog account is on, since a Datadog key works only against its own site's host.